**Got a Python example that returns a tool result to Claude and prints the reasoning that follows?**

This Messages API request uses the Anthropic Python SDK with Claude Opus 5.6 to read interleaved thinking, meaning reasoning between tool calls. The messages hold the user's question, Claude's `tool_use` response, and a `tool_result` whose `tool_use_id` matches that call's `id`.

```python
client = anthropic.Anthropic()
tool_use_id = "toolu_01D7FLrfh4GYq7yT1ULFeyMV"

response = client.messages.create(
    model="claude-opus-5-6",
    max_tokens=16000,
    thinking={"type": "adaptive", "display": "summarized"},
    tools=[{
        "name": "get_record",
        "description": "Get a product or supplier record by ID.",
        "input_schema": {
            "type": "object",
            "properties": {"id": {"type": "string"}},
            "required": ["id"],
        },
    }],
    messages=[
        {"role": "user", "content": "Will product MUG-7 sell out before a reorder lands?"},
        {"role": "assistant", "content": [
            {"type": "tool_use", "id": tool_use_id,
             "name": "get_record", "input": {"id": "MUG-7"}},
        ]},
        {"role": "user", "content": [
            {"type": "tool_result", "tool_use_id": tool_use_id,
             "content": "stock: 140, sales by week: 20, 35, 61, suppliers: SUP-2, SUP-5"},
        ]},
    ],
)

for block in response.content:
    match block.type:
        case "thinking" if block.thinking:
            print(f"Thinking: {block.thinking}")
        case "tool_use":
            print(f"Tool call: {block.name}")
        case "text":
            print(block.text)
```

The `if block.thinking` guard skips empty thinking blocks. In a real loop, resend each assistant response whole, thinking blocks included.